Skipping Zod in a TypeScript project comes with a trade-off for Claude's structured outputs, which return JSON that conforms to a schema. The Zod route, `zodOutputFormat()`, validates the response. The route that feeds a plain JSON schema to `parse()` leaves that step out, and breaches of constraints unsupported by the Claude API, such as `minimum`, go undetected. In the Claude TypeScript SDK, this Zod-free helper is `jsonSchemaOutputFormat()`.

```typescript
output_config: { format: jsonSchemaOutputFormat(schema) } // response is not validated
```